**Cutting off Claude's access to Microsoft 365**

To take the Microsoft 365 connector away from everyone in an organization, an Owner on a Team or Enterprise plan removes it under Organization settings > Connectors. Someone who only wants to end their personal connection can do that alone, through Customize > Connectors in Claude. These two controls, one organization-wide and one individual, make up the connector's revocable access.